**Q: My Prometheus stack is up locally. Which environment variables make Claude Code ship its metrics there, and what if the endpoint wants a token?**

Kashyap Coimbatore Murali's Claude Code ROI guide (anthropics/claude-code-monitoring-guide) uses OpenTelemetry's OTLP exporter over gRPC. Set these variables, then start Claude Code:

```bash
export CLAUDE_CODE_ENABLE_TELEMETRY=1
export OTEL_METRICS_EXPORTER=otlp
export OTEL_EXPORTER_OTLP_PROTOCOL=grpc
export OTEL_EXPORTER_OTLP_ENDPOINT=http://localhost:4317

# Optional: Set authentication if required
# export OTEL_EXPORTER_OTLP_HEADERS="Authorization=Bearer your-token"

claude
```

The first line enables telemetry. The following three select the `otlp` exporter, the `grpc` protocol and the local endpoint on port 4317. Authentication is optional in the guide's setup: when your endpoint requires it, uncomment the `OTEL_EXPORTER_OTLP_HEADERS` line and replace `your-token` with your bearer token before running `claude`.